A market-research team is building an assistant that must look things up online, save notes to files and run shell commands to crunch numbers. Their backlog has a ticket for each ability: a command runner, a file writer and a search wrapper.

With Claude Managed Agents (beta), those abilities come prebuilt. An agent is the definition of a model, system prompt and tools, and listing the tool type `agent_toolset_20260401` on it enables bash, file operations, web search and more. In the Python SDK a single entry is enough:

```python
from anthropic import Anthropic

client = Anthropic()

agent = client.beta.agents.create(
    name="Research Assistant",
    model="claude-opus-5-6",
    system="You research markets and write notes.",
    tools=[{"type": "agent_toolset_20260401"}],
)
```

One condition affects the web tools. If the sandbox's environment uses `limited` networking, web search and web fetch return nothing until hosts are added to `allowed_hosts`.